Before spending time on setup, a solo patent attorney wants to see what a sample run looks like. The `fto-triage` skill in the ip-legal plugin of Anthropic's claude-for-legal repository has a provisional mode for an unconfigured practice profile. When he says "provisional," the skill has Claude run the freedom-to-operate triage, a structured first look at potentially blocking patents, with four generic defaults: middle risk appetite, lawyer role, US jurisdiction and no playbook. Having no playbook means Claude does the full analysis rather than matching against a position list.

The reviewer note and every finding block carry the tag `[PROVISIONAL]`. At the end of the output, Claude appends a note that begins "That was a generic run against default assumptions" and invites him to run `/ip-legal:cold-start-interview` for output calibrated to his playbook, jurisdiction and risk appetite.